Writing memos, reviewing requests for proposals (RFPs), handling casework and making decks are the four tasks Anthropic named as work that agency staff can hand to Claude. Delegation of this kind is possible because the tool operates directly on files on the user's desktop. That tool is Claude Cowork, which entered public beta in Claude for Government Desktop on July 7, 2026.